In a construction crew's group chat, Claude looks up delivery times, and every event, such as "Maria joined the channel", is appended to the history as it happens. Occasionally a request fails with "tool_use ids were found without tool_result blocks immediately after".

That error from the Claude API is a cue to check how the tool results are formatted. The `assistant` message holding `tool_use` blocks (tool requests) must be followed directly by the `user` message holding their `tool_result` blocks. A join notice that lands between the two breaks the rule.

The chat should hold such events until the results are in place. Inside the results message, `tool_result` blocks come first and any text follows them. With async tools, the adjacency rule covers a call's first `tool_result`, and later blocks for that call go in later messages.